**Drafting Snapchat Marketing API reporting requests**

Someone who needs a Snapchat Marketing API reporting request drafted, with stats grain, windows, pagination and spend units checked, can find a skill for that task in the Claude marketplace on claude.com. It comes with the Snapchat Ads – Automations.app plugin, where it is listed under the name snapchat-ads-api-report-plan.